`speed: "fast"` sent to a Claude model that lacks fast mode support normally produces an error. Claude Opus 4.6 is the single exception: it doesn't support fast mode, but a request carrying the `fast-mode-2026-02-01` beta header succeeds, runs at standard speed, and reports `usage.speed` as `"standard"`. The exception has its own limit. On Claude Models on Google Cloud (Anthropic managed), the same Claude Opus 4.6 request returns a `400` error even with the header.